In the last step of removing a Claude Enterprise MCP tunnel, a Docker Compose install has its credentials cleared by deleting one directory. Spell out the full path, so that other directories with that name are left untouched, and do this on every install:

```bash
sudo rm -r /path/to/mcp-tunnel/data
```

The target is the install's own `data/` directory.